**Decision guide: does the Claude bash tool fit the job?**

The bash tool lets Claude request shell commands that your application executes in your own environment. The questions below settle whether it suits a project.

**Is the work expressible as shell commands?** File operations fit well. Examples are counting and listing data files with `wc -l *.csv && ls -lh *.csv`, searching source with `find . -name "*.py" | xargs grep "pattern"`, and archiving a directory with `tar -czf backup.tar.gz ./data`. System tasks fit too: `df -h && free -m` checks resources, `ps aux | grep python` inspects processes, and `export PATH=$PATH:/new/path && echo $PATH` sets up the environment.

**Does it need a window?** Then the bash tool is the wrong choice, because the session offers a command line only and can't run GUI applications.

**Is it offered where you deploy?** The tool works on every model through the Messages API, on each of these platforms:
- Claude API
- Amazon Bedrock
- Amazon Bedrock (bedrock-runtime)
- Claude Platform on AWS
- Claude Models on Google Cloud (Anthropic managed)
- Claude Models on Google Cloud (Google managed)
- Microsoft Foundry

**What is its data-handling status?** The bash tool is eligible for zero data retention, though restrictions apply to Covered Models, and it is eligible for HIPAA readiness. It is a client-side tool that runs in your environment. The eligibility covers the `/v1/messages` endpoint used with the `bash` tool.